Monday's ticket for a developer at an elevator maintenance firm reads only "make Claude's fault report summaries better." There is a rough prompt left by a colleague, but no agreed standard and no test reports. The developer is tempted to start adding examples and see what happens.

The order of work for Claude prompt engineering puts that step later. Anthropic's guide assumes three things: clearly defined success criteria for the use case, some ways to test empirically against them, and a first draft prompt to improve. When any of the three is missing, time goes into establishing it first. This developer has the draft and lacks the other two, so the opening job is to define what a good summary is and build tests for it, using "Define success criteria and build evaluations" for guidance. Had the draft been missing, the Claude Cookbook's metaprompt recipe could generate one.